An eligible end customer is a business customer to whom a company building on Claude may offer zero data retention (ZDR) on the models its ZDR terms cover. The group is narrower than the company's full customer list, because not every end customer qualifies. User profiles don't change this: having them doesn't make an end customer eligible. A further limit applies to an end customer that serves Claude to customers of its own. For that end customer, ZDR is possible only for internal use.